Leila, a general counsel supervising a sale, needs to see why each contract her team reviewed was put on the disclosure list or left off it. A bare list of included contracts would not show her the ones that were excluded.

Step 2 of the material-contract-schedule skill, from the corporate-legal plugin in Anthropic's claude-for-legal repository, produces that record. Each contract reviewed in diligence gets a row showing which prongs (tests within the purchase agreement's Material Contract definition) it meets and whether it is included on the schedule:

| Contract | Meets prong(s) | Include |
|---|---|---|
| [name] | [$X+ annual value; CoC provision] | Yes |
| [name] | [none] | No |

CoC stands for change of control. A contract that meets any prong is marked Yes, and one that meets none is marked No.